**Gating surfaces with groups and custom roles**

Custom roles assigned to groups let Claude Enterprise admins control who reaches high-intensity surfaces. For example, only members of an "Engineering" group get Claude Code, while other users see just Chat and Claude Cowork. The gating takes effect only for members whose organization role is set to Custom. Anyone left on the built-in User role keeps everything that is enabled org-wide.